**Where camera, audio and sharing controls live in the Zoom Video SDK for Web**

To work with video, audio, virtual backgrounds, screen sharing or processors in a Zoom Video SDK for Web session, first join the session and then ask the client for its media object. The getter is `getMediaStream()` on `VideoClient`, and it carries the warning "AFTER join!" in the Zoom plugin's API reference (partner-built, hosted in anthropics/knowledge-work-plugins). What comes back is `Stream`, the Level 2 object in this hierarchy:

```
ZoomVideo (module)
  └── VideoClient (singleton)
      ├── Stream (media operations)
      └── Feature Clients (chat, recording, etc.)
```